# How to Check Slash Command Frontmatter Before Committing

The command-development skill in Anthropic's plugin-dev plugin supplies a six-item checklist for the YAML frontmatter, the optional metadata block, of a Claude Code slash command. The steps below run it against the skill's "Complex Command" deployment example, which uses all common fields:

```markdown
---
description: Deploy application to environment
argument-hint: [app-name] [environment] [version]
allowed-tools: Bash(kubectl:*), Bash(helm:*), Read
model: sonnet
---

Deploy $1 to $2 environment using version $3

Pre-deployment checks:
- Verify $2 configuration
- Check cluster status: !`kubectl cluster-info`
- Validate version $3 exists

Proceed with deployment following deployment runbook.
```

1. **Validate the YAML.** Invalid syntax is a listed common error, and validating the YAML is its fix.
2. **Measure the description.** It should be under 60 characters, as this one is.
3. **Inspect the `allowed-tools` format.** A bare `allowed-tools: Bash` is an error because the command filter is missing; the fix is the `Bash(git:*)` format. Both Bash entries above carry filters. The skill's "Standard Command" for reviewing Git changes does the same, pairing a `description` with `allowed-tools: Bash(git:*), Read` and listing changed files inline:

   ```markdown
   Current changes: !`git diff --name-only`
   ```

4. **Confirm `model`, if specified.** `model: gpt4` is invalid; the accepted values are `sonnet`, `opus` and `haiku`.
5. **Match `argument-hint` to the positional arguments.** Here `[app-name]`, `[environment]` and `[version]` line up with `$1`, `$2` and `$3`.
6. **Review `disable-model-invocation`.** The checklist asks that this field, which blocks programmatic invocation when true, be used appropriately. The deployment example omits it.